**Q: New to this. How do I let a person, me or a teammate, talk to my Claude Code session through the Telegram bot?**

The Telegram plugin in Anthropic's claude-plugins-official repository has a pairing flow for this, and `pairing` is the default DM policy. It takes three steps. First, the person sends the bot a direct message on Telegram. The bot then replies with a code. Finally, you approve that person from Claude Code by passing the code to the access command:

```
/telegram:access pair <code>
```

Each person is approved with a separate pairing. The plugin's `/telegram:configure` skill describes pairing as a temporary way to capture Telegram user IDs you don't know, meant to be turned off once those IDs are in.